An advertiser who wants to know which search terms or products are wasting spend on retail media, or who wants to research shopper keywords, can do that work from Claude with a plugin built for Amazon Ads and Walmart Connect. The claim that it handles both jobs comes from its listing in the Claude plugin marketplace, where it is named Adspirer Retail Ads.